A chess-coaching site lets players pick among many Claude models. Each game review starts with deep analysis and ends in light chat, where the site wants less effort spent without losing its prompt cache. The team wants the host with the broadest model choice.

The feature is per-message effort (beta value `mid-conversation-output-config-2026-07-01`): an empty-content `system` message in the Messages API carries the new level in `output_config.effort`. Four platforms share its widest list: the Claude API, Claude Models on Google Cloud (Anthropic managed), Claude Models on Google Cloud (Google managed) and Microsoft Foundry (hosted on Anthropic). Each supports these ten models in beta:

- Claude Fable 5.2 and Fable 5.1
- Claude Mythos 5.2 and Mythos 5.1
- Claude Opus 5.6, Opus 5.5 and Opus 5
- Claude Sonnet 5.6 and Sonnet 5.5
- Claude Haiku 5.5

Other platforms list fewer models.